**Q: What does the result of a classifier eval look like?**

In Claude Code, `/eval-builder classifier` tests a custom Claude Approvals classifier on past pull requests whose expected answers you supplied. Here is a shortened example summary:

```text
Right       5 of 6 answers (83%), each by more than half of its case's 3 reviews
Wrong       pr-2092 (high, expected risk = low)
```

The `Right` line reports 5 correct answers out of 6, or 83%, each reached by more than half of that case's 3 reviews. The `Wrong` line names the missed pull request, `pr-2092`, where the classifier answered `high` and the expected risk was `low`.

This public beta needs a Claude subscription, Claude Code v2.1.346 or later, and an `outputs` key that uses `criteria` or `ordinal` types.